**What happens to a user's scheduled Claude jobs once our Enterprise IP allowlist blocks them? Do they wind down after a while?**

They don't wind down. When the Claude Enterprise IP allowlist (beta) blocks a user, that user's cloud scheduled tasks go on starting new runs, either on their schedule or in response to GitHub events, and no time limit applies. This holds for scheduled tasks in Cowork, scheduled tasks in the unified Claude experience, and Claude Code cloud scheduled tasks. Meanwhile the user is unable to open or edit those tasks in the Claude apps while connecting from outside the listed IP ranges.